To build an allowlist for a webhook receiver, a developer at a bike-courier dispatch company watched a morning of logs and approved the one Anthropic range that showed up. Sampling logs like this can miss a range that's equally valid.

Anthropic maps kinds of traffic to its outbound ranges, the addresses it connects from. Webhooks can come from either `160.79.104.0/21` or `153.61.216.0/21`, and the same pair applies to connectors, inference hooks and Git host traffic. The receiver's allowlist must cover both:

```text
160.79.104.0/21
153.61.216.0/21
```

Listing `153.61.208.0/20` in place of the second line also works, because that larger range contains `153.61.216.0/21`. The mapping doesn't cover every kind of traffic, so the dispatch team shouldn't treat it as a full inventory of what Anthropic sends.